The `code` tool category in the freeform breakout of Anthropic's Agent SDK workshop does not take JSON files from the freeform data directory, `02-breakouts/freeform/data`. A participant who enables `code` points `DATA_DIR` at an actual code directory instead. This sets it apart from `knowledge`, `schedule`, `support` and `ops`, which each expect JSON files of a defined shape to be dropped into the data directory.